None of the listed choices may suit a user who is asked which change to try on a Claude-powered app during eval hill-climbing (`/claude-api hillclimb`). A free-text answer is still possible, because the question tool adds that option automatically, which makes a manually added "Other" redundant. The tool is `AskUserQuestion`. Where it is missing, as can happen in headless runs, questions are instead asked briefly and one by one.